A diagram showing all the maps of an RPG Maker game and the connections between them is something Claude can draw for an MV or MZ project. Whereas `/explain-map` deals with just one map, this whole-game view has its own command in the RPG Maker Helper plugin by oasis-b, and that command is `/world-map`.